Solar installers photograph a finished roof on their tablets, while the planned panel layout lives at a link on the company's design server. The job-review app currently makes one call per picture and shows two unrelated descriptions.

Both pictures fit in a single Claude API user message, even though they are supplied differently. With the C# SDK, add one `ImageBlockParam` per image to the message's `List<ContentBlockParam>`. Each chooses its own source: `Base64ImageSource` for the local PNG, `UrlImageSource` for the hosted one. A `TextBlockParam` with the question follows them, and `client.Messages.Create` sends the whole message to `claude-opus-5-6`.

```csharp
string imageData = Convert.ToBase64String(File.ReadAllBytes("roof.png"));

var response = await client.Messages.Create(new MessageCreateParams
{
    Model = "claude-opus-5-6",
    MaxTokens = 1024,
    Messages =
    [
        new UserMessageParam
        {
            Content = new List<ContentBlockParam>
            {
                new ImageBlockParam { Source = new Base64ImageSource { Data = imageData, MediaType = MediaType.ImagePng } },
                new ImageBlockParam { Source = new UrlImageSource { Url = "https://example.com/layout.jpg" } },
                new TextBlockParam { Text = "What is in these images?" },
            },
        },
    ],
});
```